**Replacing a runner to move sessions that stay queued**

Replacing a runner is the second of two steps when Claude Code sessions remain queued on a small fixed fleet. The first step is to restore the proxy or repair its certificates. Sessions can get stuck this way after each runner in the fleet has failed them, which is an aftereffect of a self-hosted Agent Proxy outage.